**No async call has even started, and my request with the advisor tool already returns a 400. How?**

Check whether the wait tool is declared. On the Claude Messages API, the advisor tool can be used with async tools, on one condition: the advisor's `model` must support async tools whenever the request has any of these:

- the wait tool, which Claude calls to wait for slow results
- a running result, a `tool_result` with `status: "running"`
- a late result, a later `tool_result` for the same call

The wait tool alone is enough to trigger the condition, so the first request of a conversation can fail before any call runs. Set the advisor's `model` to one that supports async tools.